A go/no-go check, a decision on whether to respond at all, is required by the proposal-builder skill in Anthropic's Small Business plugin before Claude writes anything for an RFP (request for proposals). If the owner cannot meet a mandatory qualification, Claude is told to say so immediately, since a full response from a disqualified bidder is a wasted evening. The skill's example:

```
Go/no-go: This requires a USD 2M umbrella policy and you carry USD 1M. That's
disqualifying unless you can bind additional coverage before the 8th.
Worth checking before I write the rest?
```